An accounting startup's invoice-reconciliation agent gets the same round token figure for every job, a number someone guessed. The developer wants evidence for a better one.

The figure is a task budget, Claude's advisory token total for a full agentic loop (beta on the Messages API, header `task-budgets-2026-03-13`). Size it by measurement. Run a representative sample of tasks without `task_budget` set and record the total tokens for each task. In Python, one request's output count is read like this:

```python
client = anthropic.Anthropic()

response = client.messages.create(
    model="claude-opus-5-6",
    max_tokens=4096,
    messages=[{"role": "user", "content": "Reconcile these invoices."}],
)
print(response.usage.output_tokens)
```

`usage.output_tokens` covers text, thinking and tool calls. For a loop, sum it across every request, then add the tokens of the tool results appended between requests. That per-task total replaces the guess or fixed default.